**Not every SDK hands back a single final tool-use message**

Teams that maintain Claude integrations in several languages may assume that one call always yields the last message of the beta tool runner, as `runner.until_done()` does in Python. That assumption fails twice. In Ruby, running the loop to its end produces every message Claude sent, through `runner.run_until_finished`. In Java, no shortcut method is provided at all; the pattern is a `for (BetaMessage message : runner)` loop over the `BetaToolRunner` that overwrites a variable on each pass, leaving the last `BetaMessage` once the loop is exhausted.